A tutoring session that resends its whole history on every Claude API call accumulates input tokens turn after turn. Once the count reaches a trigger, 150K by default, the API can summarize the older context server-side without the application writing its own summarizer. That beta feature is called compaction. It is available on Sonnet 4.6+, Opus 4.6+, and Fable / Mythos 5/5.1/5.2, and the `compaction` block it returns must stay in the history.